The investment banking plugin is an add-on in Anthropic's open-source financial services plugins for Claude. It drafts CIMs (confidential information memorandums), teasers, and process letters. It also builds buyer lists, runs merger models, and creates strip profiles. Like the other add-ons, it builds on the financial analysis core plugin, which supplies shared tools and data connectors and should be added first.